Pasting `https://auth.abc123.tunnel.anthropic.com` into a browser gets a developer at a bike-share operator nowhere. He planned to send employees to that address as the login page for a station-status MCP server in Claude Enterprise.

That address is a tunnel hostname of an MCP tunnel. A tunnel hostname accepts connections only from Claude, so a browser can't load it.

An OAuth sign-in through the tunnel has two callers with different needs:

- **The member's browser** calls the authorization endpoint. It must be public, or on a corporate network that the member's device is on.
- **Claude** calls the metadata, the token endpoint and any dynamic client registration endpoint. Each must be public or on a tunnel hostname.

The developer therefore keeps the login page on a host that employees' devices reach, and uses tunnel hostnames only for the private endpoints that Claude calls.